**We redeployed our worker while a Claude Managed Agents session was calling one of our custom tools. The worker reopened the stream, and the session has sat idle ever since. What happened?**

The session deadlocked. The server-sent events (SSE) stream in Claude Managed Agents has no replay, so your new connection never received the tool call that was waiting for an answer. The client disconnects, the session idles, the client reconnects, and no client resolution happens.

This occurs when the stream drops while an `agent.tool_use`, `agent.mcp_tool_use` or `agent.custom_tool_use` is pending resolution. A call whose `evaluated_permission` is `ask` waits for `user.tool_confirmation`, and a custom tool's call waits for `user.custom_tool_result`.

To avoid it, open the stream on every connect or reconnect, fetch `GET /v1/sessions/{id}/events`, and dedupe by event ID before proceeding.